**One run ends and a second begins**

Picture an agent in Claude Managed Agents (beta) that finishes a dynamic workflow run over hundreds of documents, reads the run's ending notice from the server, and starts a follow-up run in the same turn. A client that stopped when the first run ended would miss the second. Completion needs two conditions together: no run is open, and the agent has read the notice. The earliest `session.status_idle` with `stop_reason` `end_turn` and no open run satisfies both, provided that a client request such as an interrupt did not produce it.